An invented incident, told as a chat conversation from the first alert through to resolution, is what the On-Call Kit keeps in one of its test fixtures. The made-up story moves through a first guess (slow upstream CI, rejected because pipeline durations were normal), an investigation using the `mq.depth` panel and the command `grep 'lease\|lock' coordinator.log`, a root cause of queue depth growth from a retry storm, and a fix of pausing retries. Labeled fictional, this thread lives in the anthropics/oncall-kit repository at `test-fixtures/corpus/threads/INC-2033.md`.